A product manager at a health software company is asked what changed for another vendor after it switched the model behind a chart summary feature. She needs concrete results. Anthropic's customer story about Elation Health, an electronic health record (EHR) and billing platform for primary care, lists three. Median time to first insight for chart review fell by 61%. Usage of Clinical Insights, Elation's feature for summarizing patient charts, doubled after the migration to Claude. Prompt engineering also became simpler, because Elation removed workarounds it had needed for other model providers. The model behind Clinical Insights is Claude Haiku 4.5. In her report, she attributes the figures to Anthropic's account and notes that the 61% describes a median time to start seeing results.